A test for a grocery delivery agent on `claude-opus-5-5` asserts that five tool calls come with five explanatory notes. It passes on some runs and fails on others, and the developer wonders whether interleaved thinking has to be turned on or off.

Those notes are progress updates, a beta feature of the Claude API in which Claude Opus 5.5 writes a short `thinking` block before a tool call. A tool call has at most 1 update ahead of it, and Claude can skip any of them. Five calls can therefore bring anywhere from zero to five updates.

Interleaved thinking is not a condition. Updates appear with it or without it, and a single response can include both. A sound test, run with `display: "updates"` and the `thinking-display-updates-2026-08-18` beta, checks only that no tool call has more than one update.